A developer at a hotel group is about to click **Accept terms** so that a single housekeeping-roster agent can be safeguarded. He assumes the click affects only that agent's workspace and hasn't told the teams in sister organizations.

Accepting the terms for Enterprise Frontier Safeguards (EFS), in beta on Claude Models on Google Cloud (Anthropic managed), changes more than the workspaces planned for EFS. The Compliance API turns on and starts recording activity for his organization. It also turns on for any other eligible organization linked to his Verification Portal profile, and an organization linked after acceptance can get it too. In a Claude Console organization with EFS, he can't turn the Compliance API off himself.

Acceptance also lets an Organization Admin turn off Anthropic Human Review. Before clicking, he should check which organizations his profile links and warn their owners.